`RetentionKey` is the KMS key in the Enterprise Frontier Safeguards (EFS) CloudFormation template: a `SYMMETRIC_DEFAULT` key with rotation enabled, administered by the AWS account root. The S3 bucket uses it for default `aws:kms` encryption with a bucket key. That bucket is also versioned, blocks all public access, and carries the tag `anthropic-efs-template-version` with the value "2". S3 Inventory runs daily over all object versions under `slab/`, `media/`, `safeguards-data/slab/` and `safeguards-data/media/`, writing reports to the same bucket's `inventory` and `safeguards-data/inventory` prefixes, where they expire after 14 days.